**I'm making a skill that builds little web apps. I assume the starter HTML and React files belong in `assets/`. Is that right?**

Yes. The skill-creator skill in Anthropic's financial-services repository uses nearly this case as its example of when to bundle an asset. It describes a `frontend-webapp-builder` skill for queries like "Build me a todo app" or "Build me a dashboard to track my steps." Writing a frontend webapp requires the same boilerplate HTML/React each time, so an `assets/hello-world/` template containing those boilerplate project files would be helpful to store in the skill. Assets are files meant to be used within the output Claude produces rather than loaded into context, which fits project boilerplate.